Tomás, an engineering manager and admin of his company's Claude Team organization, keeps getting direct messages from new developers asking how to get in. He would like to post something in the team's Slack channel once and be done. The organization's invite link fits, because it lets teammates join directly without individual email invitations.

To get it, he follows these steps:

1. Go to Organization settings > Members and click "Add member."
2. Select the "By invite link" tab, and turn on the Invite link toggle if it is off.
3. Click the button to the right of the link to copy it.
4. Share it with the teammates to be added, for example in a Slack channel, email thread, or team wiki.

The feature exists on Team and non-SSO Enterprise plans, and each link expires 90 days after creation.